Marcus, an Owner on an Enterprise plan, plans to stop people from using their own Claude Code cloud setups on Friday afternoon. A colleague has a long refactor running right now and asks whether the switch will cut her off.

It won't end the session at once, but there is a catch. Once personal environments (Anthropic-hosted environments belonging to one person) are turned off, a session already running in one may carry on until it goes idle. After that point it can neither run commands nor reach its files. Marcus should therefore ask everyone to push their work before he makes the change.

Nothing new can begin in a personal environment while the setting is off. That covers new cloud sessions, runs of cloud scheduled tasks, and project threads. Owners get no exemption: Marcus's own personal environments are blocked the same way.